**Porting a tool's return statement between Claude SDKs**

When a tool written for the beta tool runner (the helper that runs Claude's tool calls and handles the request/response cycle) moves from one language to another, its return type has to change. A Java function produces one value, of type `BetaToolResultBlockParam.Content`. A Go handler produces two: an `anthropic.BetaToolResultBlockParamContentUnion` and an `error`. A C# `Run` delegate passes its result through `Task.FromResult`, typed as `BetaToolResultBlockParamContent`. The names look alike, but each SDK has its own.